**ZDR eligibility of Claude API features**

Zero data retention (ZDR) eligibility depends on a Claude API feature's storage needs, which differ from one API or feature to the next. A feature that can run without storing customer prompts or responses might be eligible for ZDR. If storage is unavoidable for a feature, Anthropic designs it for the smallest possible retention footprint and keeps only what is technically necessary for that feature to work.